At the start of a long migration, a frontend developer told Claude Code never to touch the generated files in one folder. Four hours later, Claude edited one of them, and she wonders where her rule went.

Compaction is a likely cause. As a conversation approaches the auto-compact window, Claude Code manages context automatically by compacting the conversation into a summary. That summary keeps her requests and key code snippets, but detailed instructions from early in the conversation may be lost. A rule typed once in the opening messages is the kind of detail at risk. The fix is to put persistent rules in CLAUDE.md, the markdown file for project-specific instructions and conventions that Claude should know every session. She adds a line there about the generated folder, so the rule no longer depends on the summary.